When a request to regenerate a webhook signing secret carries the correct `anthropic-beta: webhooks-2026-10-07` header and the Claude API still answers `404`, the feature may not be active for that organization yet. Access is granted one organization at a time, by Anthropic, and `404` is the status returned in the meantime. The feature being switched on is organization webhook endpoints, which is in beta and includes the call `POST /v1/organizations/webhooks/{webhook_endpoint_id}/regenerate_signing_secret`.